**Which Claude API feature lets a response pause, streamed or not?**

A Claude API response that pauses partway through a turn, for example at `max_tokens` or the server timeout, and can be picked up later comes from a request that has Resumable Messages enabled. Streaming and non-streaming requests are both able to pause this way. The feature has beta status, and the beta header that goes with it is `resumption-2026-10-08`.